Output token pricing for Claude models follows one ratio: it is five times the base input rate on every model Anthropic lists. In USD per million tokens (MTok), Claude Fable 5.2 charges $8 for input and $40 for output, Claude Opus 5.6 charges $4 and $20, Claude Sonnet 5.6 charges $2 and $10, and Claude Haiku 4.5 charges $1 and $5. The absolute prices differ widely between these models, while the input-to-output ratio stays at 1 to 5.